**Q: Can I just pass `os.getcwd()` as the repository for `mcp_server_git`?**

Not reliably. The Git MCP (Model Context Protocol) server, `mcp_server_git`, requires a valid Git repository path, and `os.getcwd()` may return a subdirectory instead of the repo root. The Claude Cookbook's observability agent example, written with the Claude Agent SDK for Python, asks Git for the real root by running `git rev-parse --show-toplevel` through `subprocess.run`:

```python
import shutil
import subprocess

git_executable = shutil.which("git")
if git_executable is None:
    raise RuntimeError("Git executable not found in PATH")

git_repo_root = subprocess.run(
    [git_executable, "rev-parse", "--show-toplevel"],
    capture_output=True,
    text=True,
    check=True,
).stdout.strip()
```

Pass `git_repo_root` as the value after `--repository` in the server's `args`. The `shutil.which` check raises an error early when Git isn't on your PATH.